**My MCP server already tracks slow jobs by returning a status resource that clients subscribe to. Did the tasks proposal outlaw that?**

It did not. SEP-1686, the Model Context Protocol (MCP) tasks proposal created 2025-10-20, left resource-based tracking available to servers that prefer it or already rely on it. What the proposal added was a first-class alternative: the task primitive, a standardized mechanism at the protocol level in which a task ID is used to query a request's state and result. Its argument was that tasks behave consistently everywhere, so any client can use them and host applications need no knowledge of each server's own conventions. SEP-1686 records the experimental feature from the `2025-11-25` specification, and the current specification is the authority today.